**Why a large `structuredContent` is missing from a tool result**

A host built on the Claude Agent SDK for TypeScript can find that an MCP tool's `tool_use_result` has no `structuredContent`. Starting with release 0.3.287, structured content longer than 1,048,576 JSON characters was dropped from the result. Two kinds of tools were exempt: those from SDK servers and MCP Apps tools (which received their own 8,388,608-character ceiling in 0.3.295). To tell an oversized payload from an absent one under the 1,048,576 limit, check whether the result carries `structuredContentOmitted: true`.